Thin research coverage of exemption thresholds, restrictive-covenant rules, pay-transparency law or another item is meant to be reported to the lawyer, who chooses whether lower-confidence sources are acceptable. The choices presented are a broader query, a different research tool, a web search whose results carry the tag `[web search — verify]` and should be checked against a primary source, or marking the point unverified and stopping. Claude may not quietly substitute web results or model knowledge. Anthropic's `hiring-review` skill, in the employment-legal plugin, names this rule "No silent supplement."